# Troubleshooting Claude Code: logged in with a subscription, but the session behaves differently

**Symptom: requests use an API key although you are logged in.**
Check whether `ANTHROPIC_API_KEY` is set. Its key takes the place of a Claude Pro, Max, Ultra, Team, or Enterprise subscription, and being logged in doesn't prevent that. In non-interactive mode (`-p`), Claude Code always uses the key when it is present. An interactive session asks you once to approve the key before the override happens. To go back to the subscription, clear the variable and start again:

```bash
unset ANTHROPIC_API_KEY
claude
```

**Symptom: `--betas` isn't usable on your subscription.**
The `--betas` flag requires API key authentication. Set `ANTHROPIC_BETAS` instead, since it also works with a claude.ai subscription. It takes extra `anthropic-beta` header values separated by commas, and it lets you opt into an Anthropic API beta before Claude Code supports that beta natively. You don't have to list the beta headers that Claude Code itself needs, because it already sends them.

**Symptom: Remote Control is disabled.**
Print `ANTHROPIC_BASE_URL`, the variable that redirects API requests through a proxy or gateway:

```bash
echo $ANTHROPIC_BASE_URL
```

Any host other than `api.anthropic.com` disables Remote Control. The feature is likewise disabled on Amazon Bedrock, Google Cloud's Agent Platform, and Microsoft Foundry.

**Symptom: your Anthropic profiles aren't in the directory being read.**
Look at `ANTHROPIC_CONFIG_DIR`. It overrides the path of the Anthropic configuration directory, which is where your Anthropic profiles are kept, so confirm that it names the directory you intend.